**Is there a GET route for a session's workflow runs?**

*Laptop slept, stream dropped, and I need to know what's still in flight. Claude Managed Agents beta.*

No endpoint lists runs. You rebuild the picture from the session's events. List them with the `types[]` filter set to `workflow_run.created` and `workflow_run.status_ended`; a run with a created event and no ended event is still open.

To see which open runs are idle, add `workflow_run.status_running` and `workflow_run.status_idle` to the filter and look at each run's newest status event, if it has one yet. Read that status with some caution: `status_running` doesn't mean a thread is at work, and a run paused after an interrupt might still show as running.